Admin access to all infrastructure of the Model Context Protocol (MCP) project, the ability to veto any decision, and the authority to appoint or remove Core Maintainers are listed together under one role. Core Maintainers can veto Maintainer decisions by majority vote, whereas this role's veto extends to any decision. SEP-932, the Specification Enhancement Proposal on MCP governance dated 2025-07-08 and preserved as accepted, names the holders of these powers Lead Maintainers.